Cache hits that fall to zero partway through a Claude API conversation using extended thinking can come from a changed thinking budget. The budget value counts as part of the cached prompt, so raising or lowering it between requests causes misses on cached messages. The prevention is to hold `budget_tokens` constant from the conversation's first request to its last.